For a new task to open with Claude Sonnet 5 selected at medium effort in Claude Desktop on third-party (3P), the configuration combines three settings. Placing `claude-sonnet-5` first in `inferenceModels` makes it the default model, and `"alwaysStartWithDefaultModel": true` makes new conversations and sessions begin from the defaults. The effort level itself comes from `"defaultModelEffort": "medium"`. The `defaultModelEffort` key sits at the top level, beside `inferenceModels`, not inside a model's entry.